# Questions and Answers on Income Figures and Access in tax-season-organizer

These answers describe what the tax-season-organizer skill, in Anthropic's Small Business plugin, instructs Claude to do when preparing US federal tax material.

**Can Square sales stand in for a profit and loss report (P&L)?**
No. In quarterly mode the P&L comes from the ledger. Square's payments list shows gross card receipts and only helps detect a location missing from the ledger's income line.

**Why might a Square pull come up short?**
`ListPayments` returns just the main location when `location_id` is omitted. The cross-check has to span all locations.

**The business received a 1099-K from Square. Does it belong on the contractor list?**
It does not. The skill's connector query guide says Square, as PayPal and Stripe do, issues that form to the business for card receipts above the threshold, so it is the business's own income reporting. Claude notes it for the accountant, so that gross receipts on the return reconcile to the processors.

**How is net income found in Zoho Books, which offers no report endpoints?**
It is assembled from two document lists. Income is `list_invoices` for January 1 through quarter end, with `response_option=3` giving the summed `total`. Expenses are `list_expenses` over the same range, summed on `total`. The difference must be described as an invoiced-and-recorded estimate and not as a P&L, and the accountant confirms the basis.

**Where do a Zoho Books organization's country and dates come from?**
`get_organization` supplies `country_code`, `currency_code` and `fiscal_year_start_month`, which serve the country check in the skill's Step 0 and the year-to-date dates.

**Will the skill approve bills in Ramp along the way?**
No. Ramp supports approving bills and marking them ready to sync, but the skill uses it read-only, and its guide states that nothing in the skill writes.